**The smallest request body for a new memory store**

A body with a single field is enough to create a memory store, the Claude API's container for agent memories:

```json
{
  "name": "x"
}
```

Only `name` has to be supplied; `description` and `metadata` can be left out. Two headers can be omitted as well, since `anthropic-version` and `anthropic-workspace-id` are optional strings. The beta opt-in cannot be skipped: send `agent-memory-2026-07-22` or `managed-agents-2026-04-01` in `anthropic-beta`. These rules describe `POST /v1/memory_stores`, the Create a Memory Store endpoint.